**Q: Before it builds any prospect list, what research does grow-pipeline actually do?**

Step 1 of `grow-pipeline`, a skill in Anthropic's Small Business plugin, is a web-research market read run inline. It is scoped to what informs targeting and is not a full weekly brief.

Claude is told to scan public sources on the owner's competitors and market: sites and pricing, ad and social activity, job postings, and press. It also uses the competitor watchlist if one exists, and HubSpot win-loss data when HubSpot is connected. The skill calls that win-loss data the sharpest signal available and notes it is not public.

The output covers what changed in the market, which competitors show up in lost deals, and where demand is moving. Observed facts and inferences are always labeled separately.